Fewer agents working in parallel means fewer model requests left to finish when a session reaches its budget, and so a smaller overrun. For dynamic workflows (beta) on self-hosted Claude Managed Agents, that parallelism can be limited at two scopes. Per new workflow run, lower `workflows.max_live_threads_per_run`. Across every run of a session, lower `workflows.max_live_threads`. Edit them in the settings file, then apply the change.